**After I alphabetized the tags in my hillclimb adapter, the report started clustering rows differently. What happened?**

Sorting changed which tag comes first, and position matters. In the hillclimb state schema (v2), the `tags` array on an `Example` is ordered. The report UI clusters rows by `tags[0]`, the primary grouping key, which replaces the singular `category` field from v1 of the schema. Every later entry acts as a secondary filter.

To group by task type and filter by length, put the task type first:

```json
"tags": ["summarization", "long-input"]
```

Alphabetical order turns that into `["long-input", "summarization"]`, so the row clusters under `long-input` and `summarization` becomes a secondary filter. Remove the sort, or pin the grouping tag at index 0 and sort only the rest.